A developer productivity lead at a retailer suspects that his colleagues walk Claude through the same tasks week after week. He would like to know which of those routines deserve to be packaged for reuse, and which instructions belong in the codebase.

Smart reports, the Claude Enterprise feature that shows what a team gets done with Claude and what it costs, speak to both questions. A report includes one list of recommendations. That list names recurring workflows to turn into skills, and it names rules to add to the organization's code repository. To get it, a report is run for a chosen team, date range and set of products, and Claude reads a sample of that team's transcripts. The lead can then work through the recommended skills and repository rules from a single list.